**Scope**, one of the settings in the Claude Console's **Create key** dialog, is the workspace in which a Developer API key works. Select a specific workspace when the key, the secret your code uses to call Claude, is needed only there. Select **Organization** when it is needed in several. The second option adds an obligation: every Claude API request must then carry the `anthropic-workspace-id` header naming a workspace.